# Troubleshooting: sign-ins vanish after quitting Claude Desktop on 3P

**Symptoms.** In Claude Desktop on third-party (3P), a user must repeat the in-app Google sign-in, or the sign-in to an MCP server with `oauth: true`, after every quit. Code sessions lack environment variables that the user saved in the app's settings. On a Mac or on Windows, the built-in browser forgets cookies.

**Likely cause.** The app can't use the operating system's secure storage: Keychain on macOS, DPAPI on Windows, GNOME Keyring or KWallet on Linux.

**Why the sign-ins go.** OAuth tokens from Google sign-in, and from servers with `oauth: true` in `managedMcpServers` or an `org-plugins/` plugin, normally sit in the application-data directory, encrypted with secure storage. Version 20.10192.0 or later holds them only in memory on Linux without an unlocked keyring, until the user quits the app. Version 20.12914.0 or later does likewise on a Mac whose keychain can't be opened, and on Windows while secure storage isn't available.

**Why the other symptoms appear.** While secure storage is unavailable, Code sessions don't receive the saved environment variables. The exception is `CLAUDE_CONFIG_DIR`, which they do get in version 20.24353.0 or later. During the same period, the built-in browser on Mac and Windows keeps cookies and other website data only in memory.

**First step.** Have the user restart the app, since a restart can bring secure storage back.

**Related effect.** API keys saved in the in-app configuration window live in the `configLibrary/` files. Version 4.4212.0 or later encrypts them with secure storage where the app can use it. A key that an older version saved is encrypted at the next launch where secure storage is available, so that step waits until the storage works.